**Reaching IPv6-only servers from Claude's sandbox**

*Some of our hosts have no IPv4 address. Can Claude's sandboxed tools in Claude Desktop connect to them under Claude for Government?*

They can once an administrator turns on **IPv6 in the sandbox**, found under Sessions and access on the **Config** page. It lets tools running in the sandbox reach IPv6-only hosts by way of the computer's own IPv6 connection. The setting is off by default.

It applies to Claude Desktop 1.52386.0 or later on macOS and Windows, and earlier versions ignore it. Enabling it doesn't bypass your network list: **Allowed network hosts**, the list of hostnames that tools may reach, still applies, so the IPv6-only host needs to be allowed there as well.